The `/cold-start-interview` skill in the litigation-legal plugin of Anthropic's claude-for-legal repository leaves demand-letter posture out of its setup questions. Posture here means tone, time limits, marking and signer, and it is set per matter rather than per practice. The skills `/litigation-legal:demand-intake` and `/litigation-legal:demand-draft` ask about it when they need it. The skill's stated reasoning is that those calls depend on the relationship, the amount and whether litigation is likely, so a practice-level default tends to mis-calibrate the specific letter.